Alts-brief, a skill in Anthropic's Claude for Financial Advisors plugin, recognizes two possible meanings when an alternative-investments platform returns zero positions. The client may hold nothing there, or the advisor may not be entitled to see that book on the platform. The skill directs Claude to leave the question open rather than assert either explanation, and, if the advisor expected to see positions, to suggest that they confirm their entitlements.